The platform team at a video game studio is building a review tool that inspects how Claude Enterprise is configured: who is a member, which plugins exist, which connectors are present. The team lead worries that a bug in the tool could remove a member or delete a plugin, and has started wrapping every call in a home-made check that blocks changes.

The permission itself can carry that restriction. On an Enterprise Admin API key, the `read:org_audit` scope is read-only and is meant for security audits. It lets the tool call read endpoints in Admin API user management, the Compliance API, the Plugins API, the Connectors API (in beta) and the IP allowlist (in beta), and it grants nothing that writes or deletes. The studio's primary owner creates a key with `read:org_audit` and selects no write or delete scopes on it.